Before letting her team try a plugin, tech lead Nadia wants to know what actually reads the codebase and what that part is able to do. In the Champion Kit plugin for Claude Code, the answer is a helper agent called `repo-scout`. Five commands hand their reading to it: `maturity`, `patterns`, `hackathon`, `climb` and `faq`.

Its abilities are narrow. `repo-scout` can only read files, with no shell and no file-editing tools. It reads the repo plus any files Nadia approved, such as a git history export or transcripts she chose to share, and nothing else. What it reports back is limited to counts, citations and words from fixed lists.